Am I right that the AWS Continuum plugin only flags possible security issues and leaves the fixing to me?

That undersells it, going by how the plugin is described on the Claude marketplace. The AWS Continuum listing says you can "See which risks are real and drive each one to a tested fix." So the claim covers two things beyond flagging: telling you which of the risks it finds are real, and carrying each one through to a fix that has been tested. That matches the steps the listing names for AWS Continuum, which run from discovering and prioritizing risks to validating and remediating them, all from your coding agent.